**Planned drop or hidden bug?**

Compare two Claude API harnesses that both lose preserved `thinking` blocks. One deliberately replaces old turns with its own summary and accepts the loss. The other alters earlier history through a recurring fault, and its team has stopped investigating since the errors vanished. Only the first is acting soundly; the second is masking an edit that dropping never repairs. Measuring the problem, or bridging a documented period until the fix ships, would also be valid reasons to send the beta setting involved, `prefix_mismatch_behavior: "drop_block"`.